Thinking modes across five Claude models are all adaptive, with one difference in labeling. Claude Fable 5, Claude Fable 5.2, Claude Opus 5.6 and Claude Sonnet 5.6 are listed as "Adaptive (always on)". Claude Haiku 5.5 is listed as "Adaptive", without "always on". Adaptive thinking lets the model decide how much to think, and effort steers that decision. It contrasts with extended thinking, the manual `budget_tokens` mode found on earlier models.